**Q: What are the commands to make an Ed25519 key and get the public part for MCP Registry domain login?**

For DNS authentication to the official MCP Registry (in preview), run these in your server project directory. The first `openssl` command writes the key pair to `key.pem`, the second extracts the base64 public key, and `echo` prints the TXT record to place on your domain apex:

```bash
MY_DOMAIN="example.com"

openssl genpkey -algorithm Ed25519 -out key.pem

PUBLIC_KEY="$(openssl pkey -in key.pem -pubout -outform DER | tail -c 32 | base64)"
echo "${MY_DOMAIN}. IN TXT \"v=MCPv1; k=ed25519; p=${PUBLIC_KEY}\""
```

These Ed25519 steps require OpenSSL 3.0 or later. The system `openssl` binary on macOS is LibreSSL by default, which does not implement Ed25519 in `genpkey` and fails with `Algorithm Ed25519 not found`.